**The Messages tool runner and the `bash` tool (Anthropic Python SDK)**

`client.beta.messages.tool_runner(...)`, the Messages tool runner, does not call a tool's `close`. The `bash` tool from `beta_agent_toolset_20260401(env)` should therefore not be passed to it, because each run would leak a shell. Use the session tool runner, `client.beta.sessions.events.tool_runner(...)`, or the environment worker, `client.beta.environments.work.worker(...)`, when `bash` is needed. Otherwise remove it from the list, where `env` is an `AgentToolContext`:

```python
from anthropic.lib.tools.agent_toolset import beta_agent_toolset_20260401

tools = [t for t in beta_agent_toolset_20260401(env) if t.name != "bash"]
```